Installing a Claude Cowork plugin takes a single click. The user approves the plugin and can then use its skills, which are step-by-step playbooks for Claude, either individually or chained together in a workflow. The installation is reversible: a plugin can be disabled or removed at any time from settings.